`betaZodTool` takes a Zod schema as `inputSchema`, and the Claude TypeScript SDK's beta tool runner tests every tool input against it before `run` is called. Missing or mistyped fields that the SDK's tolerant parser let through are caught at this point, and `run` never sees that input. The JSON Schema alternative, `betaTool()`, is not validated at runtime, so a tool built with it has to check its input inside `run`.

```typescript
import { betaZodTool } from "@anthropic-ai/sdk/helpers/beta/zod";
import { z } from "zod";

const getWeather = betaZodTool({
  name: "get_weather",
  description: "Get current weather for a location",
  inputSchema: z.object({
    location: z.string().describe("City and state, e.g., San Francisco, CA"),
  }),
  run: async ({ location }) => `72°F and sunny in ${location}`,
});
```